**"Set up" in the Claude Tag API**

"Set up" is the Claude Tag API's term for a Slack channel or workspace for which Claude Tag holds a settings record. The record is what gives the channel or workspace an ID in the API and a place in the API's lists. Before the record exists, it has neither. The API, a beta for Claude Enterprise organizations only, doesn't hold the full list of a workspace's channels. That list belongs to Slack.